**How does the commerce-agents merchant agent measure return on a retention send? Same as for acquisition?**

No, the marketing-campaigns skill in anthropics/commerce-agents reads return differently for each campaign shape, meaning each type of campaign. An acquisition campaign is read as attributed revenue against spend. A retention send is read by comparing what the audience did afterwards with its usual rate. Sometimes the numbers hold no such baseline. In that case the skill instructs Claude to say that the send's effect cannot be separated from what the audience would have done anyway.